`extract_and_store` is part of post-turn memory extraction in the anthropics/commerce-agents reference agents, and it drops its batch when the memory subject was purged in the meantime. Extraction reads the user and assistant text of the last exchange, via `transcript_text` in `commerce_common/turn.py`. The paths differ in how they use it: the Messages API runtimes run extraction (`update_memory`), the SDK host calls the runtime, and the hosted path writes through `save_memory` only.